**Q: I assumed Vapi MCP was read-only where calls are concerned, meaning Claude can look at call history but can't get an agent to phone anyone. Have I got that right?**

No, the connector does both. Vapi MCP, listed in the Claude marketplace, lets Claude start outbound calls from your Vapi voice agents. It also lets Claude review calls: it can list them and read their transcripts, summaries and outcomes so you can see what happened. You might ask Claude to start an outbound call from one of your agents and later ask it to read the transcript and outcome. The call tools in the connector include `create_call`, `get_call` and `list_calls`.